**API calls are all succeeding, so the storage problem can wait until Monday, right?**

*It's Friday evening. We noticed Anthropic can't write to the Amazon S3 bucket that holds our Sealed Safety Data. Enterprise Frontier Safeguards (EFS) workspace.*

No. Those successes fit the grace period: while Anthropic can't write to a customer-owned bucket that holds Sealed Safety Data, requests keep working for up to 24 hours. After that, Anthropic might refuse requests to the workspace, which would be well before Monday. Note the "up to", since a full day isn't promised.

Data is at risk as well, because Anthropic retries writes for only a limited time. Restore the bucket as soon as you can, and tell your Anthropic account team at once if writes fail for more than about an hour. EFS is in beta.